**`claude -p` exits immediately with "Input must be provided". Shouldn't it ask me for my question?**

It won't. The `-p` flag, also written `--print`, runs Claude Code non-interactively, and that mode needs the prompt supplied up front. With no prompt argument and nothing piped on stdin, it fails in any environment with:

```text
Error: Input must be provided either through stdin or as a prompt argument when using --print
```

For a one-shot reply, either pass the prompt as an argument or pipe it in:

```bash
claude -p "your question"
echo "your question" | claude -p
```

If you wanted to type back and forth, leave off `-p` and run `claude` in a real terminal.